ZDR, short for zero data retention, applies to Claude API OpenTelemetry export as follows. The feature is ZDR eligible, though restrictions apply to Covered Models. Each span has the same ZDR eligibility as the feature that produced it. HIPAA organizations can export metadata. Delivery marks a handover: the observability service you chose then holds the data, outside Anthropic, under its own retention and access controls.